**Making an MCP tool open a UI**

A Model Context Protocol tool can bring up an interactive interface: the host calls the tool, the UI gets fetched and rendered, and the result is handed to the UI once it arrives. That behavior comes from a tool definition with `_meta.ui.resourceUri` pointing at the MCP App's `ui://` resource. TypeScript servers register such a tool with `registerAppTool`, where `server` below is an `McpServer` and `resourceUri` is the UI resource's URI.

```typescript
import { registerAppTool } from "@modelcontextprotocol/ext-apps/server";

registerAppTool(
  server,
  "get-time",
  {
    title: "Get Time",
    description: "Returns the current server time.",
    _meta: { ui: { resourceUri } },
  },
  async () => {
    const time = new Date().toISOString();
    return { content: [{ type: "text", text: time }] };
  },
);
```